# The AI Governance Practice Profile

The AI Governance plugin (`ai-governance-legal`, in Anthropic's claude-for-legal repository) starts with a skill called cold-start-interview, in which Claude interviews an in-house legal team about how it governs AI. Claude writes the results into a Markdown document titled "AI Governance Practice Profile". The document carries the date it was written and invites the user to edit it directly. To produce a fresh one, the user runs:

```
/ai-governance-legal:cold-start-interview --redo
```

The template has seven sections, in this order: Company profile, Use case registry, Impact assessment house style, Vendor AI governance, AI policy commitments, Governance team and escalation, and Seed documents.

## The Company profile section

The opening section places the company in the AI supply chain. After a description of what the company does and who its customers are, it states the **AI role**: Builder, Deployer or Both, together with what that role means for this company specifically. Two sub-profiles follow, each completed only where it applies. A builder profile describes the type of AI built, the customer segments, whether models are trained or fine-tuned, and whether the AI makes consequential decisions. A deployer profile describes the AI tools in use, where AI touches the product or operations, and who owns the vendor relationship.

The **regulatory footprint** field comes with an instruction: "Only list what actually applies". The options that the template names are the EU AI Act, Colorado, BIPA, sector-specific rules, or contractual requirements only. Two further fields close the section. One lists open regulatory matters, or says there are none. The other lists external commitments, meaning voluntary commitments, public AI principles and transparency reports, or none.